**Q: Honestly, I was planning to get my document-analysis app working first and bolt on source tracing right before launch. Would the Kepler folks say that's fine?**

They would say no. One of the Kepler team's best practices in Anthropic's April 30, 2026 article is "Build for provenance from day one." Provenance is the ability to trace an answer back to its origin. The team's argument is that professionals are trained to verify everything, so provenance has to shape the entire system and shouldn't be added at the end. Kepler built end-to-end provenance from the start into Kepler Finance, its Claude-powered research platform for financial analysts, where a single click traces each number back to its exact line item highlighted in the source document.